Debugging a school-timetable builder, an engineer finds that Claude Sonnet 5.5 sometimes calls the scheduler's comments suspicious. The tool loop appends a token countdown, repeats the room rules on every step, and lets staff type while work is underway. Which one is responsible?

Any of them can be. Claude Sonnet 5.5 is trained to resist indirect prompt injection, meaning malicious instructions in tool results and other content it reads, and it sometimes misreads genuine text that way. The three features share one trait: text arrives right after tool results.

Frequency separates them from milder cases. A countdown or per-step instructions can place text there on every tool call, while an occasional one-turn reminder arrives far less often. In this interactive session the countdown should go, and staff messages belong in a user turn. If a reminder still provokes the reaction, send it less often.